**Exercise: which pods does this Claude API federation rule admit?**

A federation rule in Workload Identity Federation (WIF) decides which identity tokens may be exchanged for access as an Anthropic service account. For Kubernetes it tests the token's `sub` claim, shaped `system:serviceaccount:<namespace>:<service-account>`, and the audience set on the projected token. Consider this rule:

```json
{
  "name": "onprem-inference",
  "issuer_id": "fdis_...",
  "match": {
    "subject_prefix": "system:serviceaccount:inference:*",
    "audience": "https://api.anthropic.com"
  },
  "target": {
    "type": "service_account",
    "service_account_id": "svac_..."
  },
  "workspace_id": "wrkspc_...",
  "oauth_scope": "workspace:developer",
  "token_lifetime_seconds": 3600
}
```

All three pods below project a token with `aud: ["https://api.anthropic.com"]`. Which ones match?

- A: service account `inference-worker`, namespace `inference`
- B: service account `metrics`, namespace `inference`
- C: service account `inference-worker`, namespace `staging`

**Answers.** Pod A presents `system:serviceaccount:inference:inference-worker` and matches. Pod B presents `system:serviceaccount:inference:metrics` and matches too, because the trailing `*` turns the value into a prefix match covering the whole namespace. Pod C presents `system:serviceaccount:staging:inference-worker`, which begins differently, so it does not match.

**Follow-up.** Only pod A is meant to call the Claude API. What should change?

The `subject_prefix` should become `system:serviceaccount:inference:inference-worker`. A rule ought to be as specific as the workload allows, and the namespace-wide form is appropriate only when every service account in `inference` should map to one and the same Anthropic service account. Here the `metrics` account should not, so the wildcard goes.